Inside a music-licensing startup's TypeScript repository sits a file of hand-written interfaces. One describes the agent's team settings, and others guess at the progress messages that arrive while the agent matches hundreds of cue sheets in parallel.

The file can be deleted. The SDK release that adds dynamic workflows to Claude Managed Agents (beta) ships types for both. `BetaManagedAgentsMultiagent20261001Params` is the type for the `multiagent_20261001` block, under the same name in TypeScript and Python, and every `workflow_run.*` event has a type as well. On such a release the block is passed as written:

```typescript
const agent = await client.beta.agents.create({
  name: "Cue Sheet Matcher",
  model: "claude-opus-5-6",
  system: "You match cue sheets. For more than a few sheets, start a workflow run that reads them in parallel and combines the findings. Match one or two yourself, without a run.",
  multiagent: { type: "multiagent_20261001", workflows: { type: "enabled" } },
});
```

If the installed SDK lacks these types, the step to take is an upgrade.